**Was N26 simply buying access to Claude, or were the bank and Anthropic working together on anything?**

They were collaborating as well. Anthropic's customer story says N26 and Anthropic were partnering closely to exchange best practices on AI development. The topics it names are multi-agent approaches and secure practices around two things: Model Context Protocol (MCP) and agent-to-agent communication. The setting for those secure practices was highly regulated sectors, which includes banking, where N26 operates as a fully licensed bank. The story described the partnership as continuing to deepen.